**What actually happens when we enable the Claude Compliance API? I figured it only unlocks endpoints.**

It also starts collecting data. Enabling the Compliance API starts activity recording for your organization. For Claude Enterprise organizations, it additionally starts transcript capture for local sessions, which are sessions that run on users' machines. Enablement is the first step of setup, and what follows depends on the organization. A Claude Enterprise organization goes on to create a Compliance Access Key in claude.ai, while a standalone Claude Console organization on the Claude API creates a new Admin API key. Claude Platform on AWS and Claude Models on Google Cloud (Anthropic managed) organizations stop after enabling and create neither key.